The `zoom-mcp` skill in the Zoom plugin for Claude describes how to verify discovery of the Zoom MCP (Model Context Protocol) server. The check is to confirm that the client can see four tools: `recordings_list`, `search_meetings`, `get_meeting_assets` and `get_recording_resource`. If the client exposes raw protocol inspection, the skill names `tools/list` as the authoritative discovery source.